**Why does the speed-to-lead skill come with a whole file about what can go wrong?**

The speed-to-lead skill is part of Anthropic's Small Business plugin, published in the GitHub repository anthropics/knowledge-work-plugins. It handles incoming sales inquiries, and its gotchas reference (`small-business/skills/speed-to-lead/reference/gotchas.md`) collects "failure modes that cost real leads or real reputation." The file gives the reason for its own existence: the skill works quickly and unattended, so an error reaches people before anyone has a chance to catch it. Each entry explains why a particular mistake matters and then contrasts a bad response with a good one. Topics include generic acknowledgements, calendar slots that aren't free, drafted prices and overnight form loops.